Open leaves with hard deadlines get a weekly check in Anthropic's Claude for Legal from a scheduled agent in the employment-legal plugin, called leave-tracker. A command shares that name: deadline alerts on open leaves can be checked by running `/employment-legal:leave-tracker`. Entering a new leave in the plugin's leave register is a separate step, done with `/employment-legal:log-leave`.